**Did the read fail when `current_value` is null?**

*I log an error whenever a Compliance API Security posture control has `null` in `current_value` or `desired_state`. The log is noisy. Are these really failures?*

Many are expected. `current_value` is `null` in two situations: the control is a manual one, or no value was read for it. A manual control has `null` there every time, so the null alone doesn't identify a problem.

`desired_state` holds the recommended value, and it is `null` when there is no recommended value for this organization. The documented example shows this on the allowed email domains control (abridged):

```json
{
  "id": "allowed_invite_domains",
  "status": "descriptive",
  "current_value": "example.com",
  "desired_state": null
}
```

To learn a control's result, read `rating`, and read `status` for the reason behind it.